To stop a weather briefing agent from launching background jobs, a developer updated it with `"workflows": null`. New sessions could still start them.

The cause is how Claude Managed Agents (beta) treats `null` in a `multiagent_20261001` block: the setting takes its default. For `workflows`, the switch for dynamic workflows (agent-written programs that run many agents in the background), the default is enabled. Sending `null` therefore turns the feature on. Turning it off takes an explicit value:

```json
{
  "multiagent": {
    "type": "multiagent_20261001",
    "workflows": { "type": "disabled" }
  }
}
```

Once disabled, it remains off until a later update turns it back on. An update that omits `workflows` keeps the stored value. The `subagents` setting, which controls delegation to other agents, behaves identically: `{"type": "disabled"}` turns it off, and `null` turns it on. The `multiagent_20261001` type is not available on Amazon Bedrock.